# Welcome note for a new engineer: whose traffic is in our Claude API account?

On your first day, you'll hear that all of our Claude API traffic is "ours." From Anthropic's side that is accurate, because each request is tied to the organization that makes the call. It's also incomplete, since many of those requests start with someone else.

We have two products built on Claude. One is a support chatbot that our app's users talk to under our own brand. The other is a gateway through which we resell API access to developers. In both products, the people using Claude are our customers, and Anthropic's term for them is "end customers." Their requests reach the Claude API under our organization, and that includes chatbot users who have never seen the name Claude anywhere in the app.

The consequence shows up in enforcement. If we didn't use user profiles, the usage of a single chatbot user or gateway developer could lead to a restriction or a ban on our whole organization.

User profiles are the Claude API feature that addresses this. They let Anthropic distinguish one end customer's traffic from the traffic of our other end customers and from our own usage. A restriction or ban can then apply to one user profile instead of to the organization.

New hires often ask whether this means telling Anthropic who our customers are. It doesn't. Creating and using user profiles requires no identifying information about end customers.